Mei, a platform engineer, has seen automated scanners ignored by her colleagues because they kept reporting harmless code and problems the team had already accepted. She also needs any new check to fit the build pipeline she maintains and follow her team's own security rules. The security review GitHub action for Claude Code addresses each of these points. It applies customizable rules to filter out false positives, which are warnings about code that is not actually vulnerable, as well as known issues. It integrates with an existing CI/CD pipeline, the automated system that builds, tests and deploys code. And it can be customized to match a team's security policies. Mei can therefore write rules for the noise her team already recognizes and keep her current pipeline in place.